**Benchmarks, support and trust in one company's model choice**

Security-conscious accounting and finance customers made a vendor's established industry trust essential for one accounting software company choosing an AI model. Two other factors counted as well: results on the company's internal benchmarks, and technical support and implementation blueprints that sped up product development. After comparing several models, the company, Campfire, found these three advantages in Claude and Anthropic, according to Anthropic's case study.